If a report section in the Clinical Trial Forecast skill feeds a quantitative model, its synthesis has to end with the relevant numbers in tabular form. For each quantity the agent records a best estimate, a plausible range, the basis or citations behind it and a confidence. The skill's integrator prompt, kept in Anthropic's anthropics/life-sciences repository, requires this table under that condition and titles it "Quantities for the model".